**What `relay authenticated` does not prove**

A `relay authenticated` entry in the `tunnel-client` log of a Claude Enterprise MCP tunnel shows that Anthropic accepted the connect token. Its meaning stops short of confirming a fully working tunnel, since the line doesn't establish that the domain and the certificate are correct. Only a tool call through the tunnel proves those two things, for example when a member signs in to the connector and asks Claude to use one of its tools.